An insurance broker's agent types quotes into an old desktop program and asks a second Claude model for guidance when a form is confusing. It was written for Claude Sonnet 5 and runs on Google Cloud. Both halves need attention before an upgrade to Claude Sonnet 5.5.

The screen control relies on the computer use tool. At its launch on September 28, 2026, Claude Sonnet 5.5 did not accept the earlier `computer_20251124` version of that tool on the Claude API or on Claude Models on Google Cloud (Google managed). The broker's deployment falls under that restriction.

The second opinion comes from the advisor tool. With Claude Sonnet 5.5, that tool rejected three models as advisors: Claude Opus 4.8, Claude Opus 4.7, and Claude Sonnet 5. If the agent's configuration names one of them, a different advisor model has to replace it.